A dog walker spends most of her afternoon outdoors and wonders whether she can speak to her AI assistant without reaching for her phone. She already wears an Apple Watch and has the Claude app on her iPhone.

Anthropic announced that Claude is available on Apple Watch, with the line "Talk with Claude from your wrist." The product is called Claude for Apple Watch, and it is available on all plans, though not to some organizations. It suits her afternoons because she can start a new voice conversation on the watch itself. To set it up, she updates Claude on her iPhone and then opens Claude on the watch with the iPhone nearby.